The system prompt of a literature-search assistant already tells Claude Sonnet 5.6 to report what it found as it works. Even so, some turns run through many database queries with nothing for the researcher to read.

The missing notes are progress updates, short messages between tool calls that the Messages API displays in beta when `thinking.display` is `"updates"` and the request sends `thinking-display-updates-2026-08-18`. When a system prompt instruction has not been enough, the fix is a reminder sent from the app's tool loop. The app keeps a count of tool-calling steps that passed silently. Once that count shows the agent has gone quiet, it sends a turn-scoped system message, meaning one scoped to that turn, asking Claude for an update. Any update that follows arrives as a thinking block with text, which the interface shows as a status line.